**Q: Smallest possible config to get multi-agent going in Claude Managed Agents? Must I create helper agents first?**

Add this to the agent's definition:

```json
{
  "multiagent": { "type": "multiagent_20261001" }
}
```

The defaults enable both `subagents` (the agent delegates tasks itself) and `workflows` (the agent writes a program that runs many agents in the background). Each of them also has `inline_agents` enabled. That setting covers agents that the agent, or a workflow, defines itself, so you don't need to create helpers beforehand.

Claude Managed Agents is in beta under the header `managed-agents-2026-04-01`. This configuration doesn't apply on Amazon Bedrock, where the `multiagent` block accepts only the `coordinator` type.